**Questions and answers: the footers on a differentiated teacher plan**

The `k12-lesson-differentiation` skill from anthropics/k12-teacher-skills tells Claude to add footers to the teacher plan that state what did and did not come from the Learning Commons Knowledge Graph (KG), a connector for academic standards.

*What happens when the KG is not connected?*
Claude is to proceed from best knowledge and add a footer that begins "Generated without the Learning Commons KG." The rest depends on the subject. For English Language Arts (ELA) the full text is: "Generated without the Learning Commons KG. Standard text, prerequisite grounding, and learning components reflect general best practice." For science, where PE means Performance Expectation, it is: "Generated without the Learning Commons KG. PE grounding, OpenSciEd alignment, and progression reflect general best practice."

*Why does an ELA plan carry a footer even when the KG is connected?*
The tool `find_standards_progression_from_standard` does not return data for ELA standards, and the skill says not to call it. Prerequisite and forward standards come from knowledge of Common Core State Standards (CCSS) vertical alignment for the appropriate strand, for example the prior grade's parallel standard and the next grade's. The plan discloses this with: "Standard text retrieved from the Learning Commons KG. Prerequisite and forward standard grounding reflects CCSS [strand] vertical alignment."

*What are the strands that `[strand]` refers to?*
CCSS ELA has five: Reading Literature (RL), Reading Informational (RI), Writing (W), Speaking and Listening (SL), and Language (L).

*When is the strand identified?*
It is identified before the KG is called. The strand affects the structure of the differentiation, so that a writing standard and a reading standard get different below-tier scaffolds.